**When my claude.ai usage limit stops Claude Code halfway through a job, I've always set an alarm to come back and type "continue". Still necessary?**

Usually not, if you're on Claude Code v2.1.234 or later. In interactive sessions signed in with a claude.ai subscription, automatic continue is enabled by default: Claude Code waits in the session and resumes the task by itself once the limit resets. During the wait, the bottom of the session tells you the timing:

```text
Usage limit reached · limit resets 3:45pm
Continuing automatically at 3:45pm · esc to cancel
```

The session has to stay open; exiting ends the wait. Claude Code also won't begin waiting on its own in some cases, including Remote Control and agent team teammate sessions, or a reset more than 24 hours away.